**Registering marketplaces and toggling plugins in Claude Code**

To register a plugin marketplace for a repository or for a whole organization, add it under `extraKnownMarketplaces`. To switch a single plugin on or off at a given scope, use `enabledPlugins`. Claude Code accepts these two keys in `~/.claude/settings.json` (user), `.claude/settings.json` (project), `.claude/settings.local.json` (local), and managed settings.